AES treated security as paramount when it chose Claude on Google Cloud for its safety audits, according to Anthropic's case study. Running Claude there provided the enterprise-grade security that the energy company needed for its sensitive data. Dr. Marwan Sherri, Data Scientist at AES, said: "Integrating Google Cloud with Claude made it easier to get approval to start API calls. Because it's already integrated and all security issues are addressed."